**Q: Isn't `max_tokens` only about the visible reply? I sized it to our typical two-paragraph answer on the Claude API and figured thinking was counted elsewhere.**

With thinking on, `max_tokens` covers thinking and tool calls as well as text. A cap sized for two paragraphs can be used up before Claude writes a word of the answer, and the request ends there.

The API enforces `max_tokens` on a single response, and the model can't see the limit, so it has no way to pace itself to it. Treat the parameter as a backstop against a runaway response and set it above what healthy requests need. It is not a latency tuning knob. If general latency advice suggests it as an output limit, use it only in this backstop role.